**Workflow of claude-code-security-review**

The claude-code-security-review GitHub Action works in five steps, using Opus 5.6 as its default Claude model.

1. PR analysis: when a pull request is opened, Claude analyzes the diff to understand what changed.
2. Contextual review: Claude examines the changes in context, considering their purpose and potential security implications.
3. Finding generation: issues are identified with detailed explanations, severity ratings and remediation guidance.
4. False positive filtering: low-impact or false-positive-prone findings are removed.
5. PR comments: findings are posted as review comments on the specific lines of code.